A `server_tool_use` or `mcp_tool_use` block in a refused Claude response rules out the tokenless retry in fallback credit recovery (beta, `fallback-credit-2026-07-01`), because a retry without the refusal's credit token would run the server tools again. The 400 error from the last attempt that carried the token then reaches the application, which can display the cost or ask before rerunning the tools. In this Python check, `attempts` lists pairs of messages and token:

```python
types = {block.type for block in response.content}
if types.isdisjoint({"server_tool_use", "mcp_tool_use"}):
    attempts.append((messages, None))
```